**When is Vault Agent required next to cma-server?**

*I thought every HashiCorp Vault setup needed it.*

A self-hosted Claude Managed Agents server calls for Vault Agent with one of its three login methods, `token_file`. With Docker Compose, on a host, or with the server Helm chart, use `approle`, where the server logs in with a role ID and a secret ID that it reads from a file.

Choose `token_file` when you want a Vault login method other than `approle` or `kubernetes`. Run Vault Agent beside the server, have it write its token to a file, and name the file in the `secret_store` block:

```yaml
secret_store:
  type: hashicorp_vault
  address: https://vault.internal:8200
  prefix: cma-server/prod/
  token_file: /run/vault/token
```

Set only one login method in the block.